Mei is weighing a home loan and has been staring at screenshots of repayment graphs. A fixed picture gives her nothing to work with, and she would like a visual that she can actually explore while she thinks through the numbers.

Claude's custom visuals in chat suit this. On Claude web or desktop, where the feature is in beta, she can give Claude the loan figures and ask for an interactive visual of the repayments.

Interaction is possible because Claude generates these visuals using HTML and SVG, which are web markup and vector graphics. Mei can therefore interact with the result right there in the conversation. She can also ask follow-up questions about it and have Claude make changes as she goes.